Fiona Fung said at Code w/ Claude SF 2026 that she had indexed heavily on two profiles for the Claude Code engineering team. One was creative builders with product sense, people deeply curious and passionate about shipping products that solve problems. The other was engineers with deep systems expertise. On joining, she noticed the team was missing experts with systems backgrounds, which it needed when building Claude Code on the Web so that Claude could run everywhere. She indexed less on raw throughput, saying "the models handle that."